**Auto-allowed pushes to a remote not named `origin`**

A repository may push somewhere other than `origin`, either because `remote.pushDefault` names another remote or because its only configured remote has a different name. As of July 9, 2026, version 2.1.206 of Claude Code auto-allowed `git push` to such a remote, alongside `origin`, in one command. That command was `/commit-push-pr`.